**Q: We're a Claude Enterprise organization using Claude Tag. Can I work with it from Python, including its Slack settings and some adoption numbers?**

Yes, and support came in stages in the Anthropic Python SDK. Version 2.3.0, released on 2026-10-23, added Claude Tag endpoints for Claude Enterprise organizations. Version 2.8.0, released on 2026-11-10, added two more pieces: the `reply_mode` field in Claude Tag Slack channel settings, and Claude Tag metrics in the analytics summaries report and the analytics users report. The endpoints alone need 2.3.0. Since you want the Slack channel setting and the metrics as well, install 2.8.0 or later.